A client that wants to hear about changes on a Model Context Protocol (MCP) server, such as a modified tool list, has to ask for them. In protocol version `2026-07-28`, being connected to the server is not enough, because change notifications are opt-in. The client states which notification types interest it and keeps a long-lived stream open, and the server sends matching notifications over that stream as changes occur. The name of this stream is `subscriptions/listen`.